**How do version numbers work for agents in Claude Managed Agents? Does every update call bump them?**

Only updates that change something do. In Claude Managed Agents, an agent is the stored object holding the model, system prompt, tools, MCP servers and skills. Each `POST /v1/agents/{id}` call that actually alters that object produces a new immutable version. The version is a sequential integer: it begins at 1 and goes up with each changing update.

An update that leaves the agent as it was creates no new version, and the response returns the version that is already current. So if an agent is at version 4 and your update modifies its system prompt, you get version 5. An update that changes nothing returns 4.